A full-feed integration is one that reads the whole Compliance API Activity Feed, with no `activity_types[]` filter that excludes Security posture activities (`org_security_control_attestation_updated`). It already receives those activities but needs two checks. The first concerns unrecognized values: the handler should pass through any `type` or field value it does not know. The second concerns late activities: reading only newer activities misses one that becomes queryable late, so the integration needs a 4-hour re-read on each run and a daily 15-day re-read.